Someone always asks Elena where the ideas in her staff trainings come from. She is a literacy specialist preparing to lead the workshop from AI Fluency for pK-12 Train the Trainer, a Claude Academy course, and she wants a credits slide that names the people behind the approach correctly.

The course is based on the AI Fluency Framework, which two professors developed. They are Prof. Rick Dakan of Ringling College of Art and Design and Prof. Joseph Feller of University College Cork. Elena can credit Dakan and Feller, with their institutions, for the framework. The course itself has different creators: it came from a partnership between Anthropic and the American Federation of Teachers. Her slide can list the framework's developers on one line and the course's partners on another.